`OutputConfig`, imported from `com.anthropic.models.messages.OutputConfig`, is the object that holds the effort setting in the Claude Java SDK. Effort is nested there, and `MessageCreateParams.Builder` has no `.effort()` method of its own. Build an `OutputConfig` with the desired level and attach it to the request through `.outputConfig(...)`.

```java
import com.anthropic.models.messages.OutputConfig;

.outputConfig(OutputConfig.builder()
    .effort(OutputConfig.Effort.HIGH)
    .build())
```